Not every application that needs a private MCP server is built on Claude Managed Agents sessions, and MCP tunnels on Claude Platform (research preview) do not require one. A wiki server routed through your tunnel, for instance, can be added to an agent from the Claude Console's Sessions page. As an alternative, with the tunnel stack running inside your network, that same tunneled server can be called from the Messages API.